**I'm writing client-side validation for MCP server declarations. What are the exact rules?**

For Claude Managed Agents (beta), MCP (Model Context Protocol) servers are declared at agent creation in the `mcp_servers` array. The array is called `mcpServers` in Java and PHP, `McpServers` in C#, and `MCPServers` in Go. Check three required fields on every entry:

- `type` must be `"url"`.
- `name` must be 1–255 characters and unique within the agent.
- `url` is the remote MCP server's endpoint, up to 2,048 characters.

```json
{ "type": "url", "name": "github", "url": "https://api.githubcopilot.com/mcp/" }
```

No token belongs in the entry, since authentication arrives at session creation. On Amazon Bedrock, AgentCore Gateways replace server URLs.